**Q: My Claude Code mod adds rows to the session. Can I label them so I can find just mine again, and what does the user see for them?**

Claude Code 2.1.333 (November 30, 2026) added `name` and `data` to the rows that a mod appends with `$.session.append`. Read rows back by name:

```js
$.session.messages({ name })
```

A named row may have no content.

The same release added drawing for these rows. The terminal raises `ui.render` at the row's name, which gives a mod the chance to draw the row. Where no mod draws it, the terminal shows one dim line of the row's text.